**We've run Ultipa for a while. When something looks off on an instance, what does the Claude integration give us for diagnosing it, and are there any admin controls?**

For monitoring, Ultipa's Model Context Protocol (MCP) server for Claude offers three tools: `get_live_metrics` for current metrics, `get_metrics_history` for past metrics, and `get_instance_logs` for an instance's logs. On the administrative side, the Claude marketplace listing names `set_log_level`, which changes the log level, and `reset_admin_password`, which resets the admin password. A troubleshooting session could pair the two groups, for example adjusting the log level and then reading the instance logs, with requests made to Claude in natural language.